**Q: Setting up the advisor tool with Claude Sonnet 5.5 doing the main work. I was going to reuse Sonnet 4.6 as the advisor. Any problem with that?**

Yes, that pairing fails. When Claude Sonnet 5.5 is the executor, the model running the request, the Claude API returns a 400 if the advisor tool's `model` is any of these:

- Claude Opus 4.8
- Claude Opus 4.7
- Claude Opus 4.6
- Claude Sonnet 5
- Sonnet 4.6

So moving from Sonnet 4.6 to Claude Sonnet 5, or to one of those three Opus versions, gives the same error. The advisor's `model` must be something outside this list for as long as Claude Sonnet 5.5 is the executor.